A subtitle-cleanup tool used at live conferences sends every request with these two values, chosen long ago to get quicker output:

```
model: "claude-opus-4-8"
speed: "fast"
```

In early November 2026 its new maintainer is checking which settings have an end date.

This pair had one. Fast mode, the faster-output option that `speed: "fast"` requests, was deprecated for Claude Opus 4.8 on October 30, 2026, with removal set for November 30, 2026. After removal, requests to `claude-opus-4-8` with `speed: "fast"` would return an error. For the subtitle tool, that meant failed calls during an event.

The stated way to keep using fast mode was to migrate to Claude Opus 5.5. The maintainer's task was to change the model before November 30, 2026. The deprecation concerned fast mode on Claude Opus 4.8.